Per-tool overrides in Claude Managed Agents (beta) live in `configs`, an array on a toolset entry (`Configs` in C# and Go). Each item names one tool with `name` and gives it its own `permission_policy`, which replaces the toolset's `default_config.permission_policy` for that tool. The agent toolset and MCP toolsets both accept the array. On an MCP toolset, `name` is the tool name that the MCP server reports. In Python, a single override looks like this:

```python
{"name": "bash", "permission_policy": {"type": "always_ask"}}
```